Plan is a permission mode in Claude Code Desktop, which is the Code tab of the Claude desktop app. Permission modes set how much Claude can do without asking for approval, and in Plan, Claude proposes an approach before starting the work. The mode is useful ahead of a large refactor. It sits alongside Auto, Manual, and Accept edits. Access to the Code tab comes with a Pro, Max, Ultra, Team, or Enterprise subscription.